ClickHouse Cloud is a fully managed analytical database. It appears in the Claude Marketplace under the label "Analytical Database" and carries the tag "Powered by Claude". Its listing there names two kinds of work that the service supports, AI applications and real-time analytics, and claims sub-second query performance at any scale. The Claude-powered part of the product is ClickHouse Agents, which is built into the service.